Ending a conversation with an agent does not remove its record in Claude Managed Agents: the transcript remains until a developer deletes it, because a session is a stateful resource. The retention term to know here is zero data retention, or ZDR. Memory stores (beta), which give agents memory that lasts across sessions, don't qualify for ZDR, unless the setup is self-hosted Managed Agents under Legacy ZDR.